Logs, metrics, traces, root cause details and CPU/memory profiling from a Dynatrace environment can all be pulled directly into a Claude Code session, so that a user looking into a production problem has that data at hand. The marketplace listing on claude.com that offers this access to environment data is the Dynatrace plugin for Claude Code.